privacy@anthropic.com is the address an organization emails to request deletion of protected health information (PHI) that Claude Tag retained and that admin controls don't delete. Claude Tag is the Claude app that works in Slack channels. Such data includes the workspace's stored memory and any transcript in another channel whose session found the message through search. The request should state the workspace, the channel, and the time of the message.